Hana is new to professional development and has a feature to build from scratch. She has six review helpers available and no idea which one belongs at which point between the first line of code and the pull request.

The README of Anthropic's PR Review Toolkit plugin (`pr-review-toolkit`) recommends a workflow that pairs each step with an agent:

1. Write code, then run code-reviewer.
2. Fix issues, then run silent-failure-hunter if error handling is involved.
3. Add tests, then run pr-test-analyzer.
4. Document the work, then run comment-analyzer.
5. Once review passes, run code-simplifier for polish.
6. Create the PR.

Only the second step's agent carries an explicit condition. If Hana's feature involves no error handling, she skips silent-failure-hunter and carries on with the tests. Opening the PR is the last step, after the polish.